**How a Security posture attestation ends**

On the Security posture page, an organization attests to a security control by recording one of three values. The Compliance API Activity Feed writes them in the `status` field as `completed` (Completed), `accepted_risk` (Accepted risk) and `control_failed` (attested as Failed). An information-only control offers the value Reviewed, which the feed stores as `completed`. One activity type, `org_security_control_attestation_updated`, covers recording, changing, re-saving and clearing an attestation, along with its automatic end.

**A person clears it.** The activity has the `action` value `cleared` and no `status`.

**It lapses.** An attestation is saved against a particular check result or current value of the control. A `lapsed` activity says that the result or value now differs from that one. No administrator needs to have touched a setting: if Anthropic rewords the current value, that alone can produce the difference. Unlike a cleared activity, a lapsed one keeps its `status`, which reports the value that ended. Any of the three can end this way, including `control_failed`. The activity may arrive later than the change behind it.

Lapses have two gaps. A manual control's attestation never receives a `lapsed` activity, and some changes that could end an attestation receive none either.

**Its end date arrives.** An attestation can be saved with an end date, but only some of those dates produce an activity when they come. An integration that reminds owners to attest again should therefore not hold its reminder until the feed announces the date.